**What happens to data left behind in a Claude migration**

Items that don't transfer from a personal Claude account to an Enterprise workspace are deleted together with that account, following Anthropic's data retention practices, and there is no reversing it. The transferred data is kept in the organization's workspace. An Apple App Store subscriber may notice the personal account staying open for a few weeks after the move, but closure and deletion still follow. All of this is the outcome of picking "Bring what you can" when a Claude Enterprise admin claims the company's email domain.